Continuous Threat Exposure Management (CTEM) is a Deloitte offering built on Deloitte Ascend. It runs discovery, validation, prioritization, and remediation as one workflow, including countermeasure design when no patch exists. According to Anthropic's May 21, 2026 article, Claude Opus's code reasoning and automated stability testing give teams the confidence to remediate in hours rather than days or weeks.